**Q: New to running Claude Code self-hosted runners. How do I check which git settings my lifecycle hooks are actually getting?**

Look at the runner's startup output. On Claude Code v2.1.280 or later, the runner prints a line containing `[runner:git] lifecycle hooks:`. It shows four things in effect for git inside the `checkout` and `post-session` hooks: the hooks path, the allowed protocols, the gpg programs and the signing mode.

The runner fixes these settings in the hooks' environment because git there reads configuration files that sessions can write. Runners older than v2.1.280 set none of them. Self-hosted environments, where a runner on your infrastructure executes Claude Code cloud sessions, are in public beta on Team and Enterprise plans.